# Worked example: Claude Code with a gateway model ID

A developer runs Claude Code through a gateway that serves a custom model ID, one that Claude Code can't resolve to a model it knows. She wants longer responses, an accurate context window, and more patience with failed requests. The numbers below are her choices for this example.

```bash
export CLAUDE_CODE_MAX_OUTPUT_TOKENS="64000"
export CLAUDE_CODE_MAX_CONTEXT_TOKENS="200000"
export CLAUDE_CODE_MAX_RETRIES="15"
claude
```

**Output.** `CLAUDE_CODE_MAX_OUTPUT_TOKENS` sets the output token maximum for most requests. For an unresolved model ID, Claude Code defaults to 32000 and caps the value at 128000, so 64000 doubles the default and stays within the cap. Had she typed 200000, Claude Code would have lowered it to 128000. Known models have their own defaults and caps, which vary by model.

**Context.** `CLAUDE_CODE_MAX_CONTEXT_TOKENS` overrides the context window size that Claude Code assumes for the active model, which is how a window gets corrected for a gateway or custom model ID. The way the override applies depends on how Claude Code resolves that ID.

**Retries.** Failed API requests are retried 10 times by default. Her value of 15 is the highest that `CLAUDE_CODE_MAX_RETRIES` allows as of v2.1.186. If the session had to run unattended through a longer outage, the right variable would be `CLAUDE_CODE_RETRY_WATCHDOG`, which as of v2.1.199 raises the default and removes the cap.

The retry count is not a guarantee, because `529` overloaded errors can end retrying earlier. With an API key on an Opus model, for example, Claude Code stops at the third `529` and shows "Repeated 529 Overloaded errors". When a fallback model is set, it switches to that model rather than showing the error.